Running an MCP (Model Context Protocol) prompt from the CLI of the example client in the Claude Academy course on Claude with Google Cloud's Vertex AI sets off four steps:

1. The system retrieves the prompt with the user's arguments interpolated.
2. It sends the complete prompt to Claude.
3. Claude executes any tool calls needed to fulfill the request.
4. The formatted result is returned.

The sequence begins once the user has selected a prompt such as "format" and chosen its required arguments.